Keisha, who volunteers as treasurer for a youth rowing club, is browsing the Claude marketplace for a way to poll parents about practice times. She finds a questionnaire tool and wants to know whether anyone has confirmed who made it.

The tool is Survey Builder, a plugin made by Jotform Inc., and its listing shows the developer tier "Verified". The marketplace explains the label this way: "Verified plugins come from developers whose identity Anthropic has verified." The label is a statement about the developer's identity, so it tells Keisha that Anthropic has verified who the developer of Survey Builder is. She can find both details on the listing, where the developer tier appears alongside the line "Made by Jotform Inc."